**When should my manual tool loop stop?**

*My Go loop against the Claude API runs any `tool_use` block it finds in the response and exits when there are none. That's enough, right?*

Check the stop reason first. The Anthropic Go SDK constant for this is `anthropic.StopReasonToolUse`, and your tools should run only when `resp.StopReason` equals it. Any other stop can cut a tool call off, so finding a block does not prove that the call is complete.

```go
if resp.StopReason != anthropic.StopReasonToolUse {
    break
}
```

Handle one case ahead of that check: `anthropic.StopReasonPauseTurn` means a server-side tool hit its iteration limit, and you re-send the request to continue. Also break if a tool-use stop arrives with no tool call, which is rare, so that you never send an empty user message.